An advisor at a two-person practice has no research subscription connected, yet she wants to raise concentration in the client's employer stock at the next review. She expects her prep notes to carry an apology about missing research, or a to-do telling her to go find some.

The pre-meeting template in Anthropic's Claude for Financial Advisors plugin, which shapes the `/pre-meeting` review prep document, says otherwise. When the research platform (the template's source 9) was not read, the research block is omitted entirely and nothing about research is written anywhere in the document. Her chosen topic becomes an ordinary talking point, drawn from the household's own sources. No line says research is missing, and the Action Items table contains no item to find, source or add research.